A patent-search tool guards its costs with a timer. Every ten seconds a background worker reads the spending of a Claude Managed Agents session and sends `user.interrupt` when the number looks too high. Between two checks, the agent keeps making requests.

A session budget is the way to cap spending, in preference to that loop. The platform checks before every model request whether consumed list cost has reached the cap. If it has, the session goes idle with `stop_reason: budget_reached` rather than terminating. A request already under way can still cross the cap before the pause.

Create the session with a budget and retire the worker. The amount is in cents, so "500" means $5. No event resumes a session paused at its cap. To continue, change the budget to a value above the consumed list cost, or remove it with `"budget": null`.